**`userPluginMarketplacesEnabled: false` in Claude Desktop v2.16120.0**

`userPluginMarketplacesEnabled`, a Claude Desktop managed key, became stricter in v2.16120.0 (2026-09-29). Set to `false`, it hid plugin marketplaces the organization did not provision in every tab and refused installs and updates from them. Sessions the app starts then load plugins only from the organization's marketplaces, the organization plugins directory, the app's own uploads and the user's own skills folder. Nothing is deleted, and removing the key or setting `true` restores them. Earlier releases only blocked adding marketplaces, so where the key was already `false`, plugins from marketplaces users had added before stop loading once the app updates.